A config template for a ferry operator's timetable-notice writer has three empty slots marked "opt-in flags". The developer wants an agent that reworks each notice until it meets a style checklist, and guesses that the agent, the checker and the model each need their own flag.

Outcomes in Claude Managed Agents do this job: the developer supplies a rubric, and the harness provisions a grader automatically. The feature is in beta on every model, and exactly one beta header is listed as required, `managed-agents-2026-04-01`. One slot is filled.

The same value appears when the Python SDK lists a session's output files, because filtering by `scope_id` requires it:

```python
files = client.beta.files.list(scope_id=session.id, betas=["managed-agents-2026-04-01"])
```

That call goes through the `beta` namespace and passes the header explicitly.